Deadline calculation can depend on the way a demand letter was delivered, so noting whether it came certified, by email, or by courier is part of triaging it in the claude-for-legal litigation-legal plugin. The same first read assigns the letter to one of six demand types: payment, breach/cure, cease-and-desist (written C&D), preservation, settlement, or other. Anthropic's plugin places both tasks in the field-extraction step of its `/demand-received` skill.